Gareth has run a small landscaping crew for a decade and is applying for facilities jobs. His resume bullets are flat and his LinkedIn profile is thin, but he does not want a rewrite that sounds like someone else.

For this, the free Recruiter BFF plugin in the Claude marketplace offers the your-materials skill. Its listing says the skill improves the user's job-search materials in their own voice. It covers resume bullets and the resume summary, the LinkedIn headline and About section, and written application answers. The skill is used when the user says something like "review my resume," which is how Gareth could begin before moving on to his LinkedIn headline or a written question on an application.